**OAuth app activity types in the Claude compliance feed**

Five activity types in `GET /v1/compliance/activities` (Claude Compliance API) describe OAuth apps and their client secrets:

- `platform_oauth_app_created`: an OAuth app was created.
- `platform_oauth_app_updated`: an OAuth app was updated.
- `platform_oauth_app_revoked`: an OAuth app was revoked.
- `platform_oauth_app_client_secret_created`: a client secret was created, so the app can authenticate with it.
- `platform_oauth_app_client_secret_revoked`: a client secret was revoked, so the app can no longer authenticate with it.

Each name is a valid value for the `activity_types[]` filter.